Conference organizers rely on a planning tool that has Claude Haiku 5.5 write minute-by-minute run sheets for multi-day events. The sheets sometimes break off before the last day. The tool reaches Claude through Converse on Amazon Bedrock (bedrock-runtime), and the developer would like the unfinished sheet continued rather than rewritten.

Resumable Messages fit the need: the API can pause a response that stops at `max_tokens` and return a resumption token, and a second request with the complete blocks and that token picks up the turn. Claude Haiku 5.5 is supported on bedrock-runtime, but Converse is the obstacle. The beta runs there only through InvokeModel, so the run-sheet call has to move to InvokeModel and carry the beta header `resumption-2026-10-08`. The feature is also unavailable in AWS GovCloud.